# Claude in Chrome: what an organization's owners control

Claude in Chrome is a browser extension through which Claude reads web pages, clicks on them and moves between sites on a user's behalf. On Team and Enterprise plans, the organization's owners govern it centrally. They make two kinds of decision: whether the extension is available for users to install, and which websites Claude may access through it.

The admin controls exist on Team and Enterprise plans. To reach them, sign in to Claude with an Owner or Primary Owner account and open **Organization settings > Claude in Chrome**, at claude.ai/admin-settings/browser-extension.

The main switch on that page is the **Enable for your team** toggle. It applies to the entire organization, turning Claude in Chrome on or off for everyone at once. Its starting position depends on the plan:

- **Team:** the extension is enabled by default. An owner who prefers that users not have access disables it.
- **Enterprise:** the extension is on by default unless the organization has already disabled it. Organizations that have enabled HIPAA are the exception. There, the extension remains off until an Owner turns it on in Organization settings > Claude in Chrome.

Browser-based AI carries risks that an owner should understand before enabling the extension. The Help Center article "Use Claude in Chrome safely" (support.claude.com/en/articles/12902428) covers the prompt injection classifiers, the safeguards in place and the risks that remain, and owners should read it first.